**Q: What does one subagent turn look like in Python in the Claude API orchestration-mode example?**

Orchestration mode fans a task out to parallel subagents, each running its own loop. A turn opens a stream, collects the final message, and records the reply in the history:

```python
with client.messages.stream(
    model=model,
    max_tokens=64000,
    system=subagent_system,
    output_config={"effort": EFFORT},
    tools=[BASH_TOOL, REPORT_TOOL],
    messages=messages,
    timeout=REQUEST_TIMEOUT_SECONDS,
) as stream:
    response = stream.get_final_message()
messages.append({"role": "assistant", "content": response.content})
```

Here `client` is `anthropic.Anthropic()`, `EFFORT` is `"xhigh"`, and the timeout is 600 seconds. `subagent_system` is the subagent's system prompt, `BASH_TOOL` is `{"type": "bash_20250124", "name": "bash"}`, and `REPORT_TOOL` defines the custom `report_findings` tool. The whole `response.content` list is appended as the assistant turn before the loop looks at the stop reason.